The operations staff at a furniture retailer automate everything in a drag-and-drop workflow tool. It offers one building block for outside services: a step that sends a web request to a URL. They want it to launch a Claude agent, and there is nowhere to install a client library.

Claude Managed Agents (beta) can be driven entirely through raw HTTP requests to `https://api.anthropic.com`. This is the approach to take when raw HTTP is needed or when no SDK is in use. Each request can be tried with cURL first and then copied into the workflow step:

```bash
curl -X POST https://api.anthropic.com/v1/environments \
  -H "Content-Type: application/json" \
  -H "x-api-key: $ANTHROPIC_API_KEY" \
  -H "anthropic-version: 2026-10-21" \
  -H "anthropic-beta: managed-agents-2026-04-01" \
  -d '{
    "name": "my-dev-env",
    "config": {
      "type": "cloud",
      "networking": { "type": "limited", "allow_package_managers": true, "allow_mcp_servers": true }
    }
  }'
```

Agents are created the same way at `POST /v1/agents`, and sessions at `POST /v1/sessions`. The agent has to exist before the session is started.